Diego tests APIs for a recipe-app team and is saving a request in his HTTP client that fetches the container of memories used by their cooking agent on Amazon Bedrock. The URL and the AWS credentials are filled in, but two header fields are blank because he doesn't know which values to type.

His request targets Retrieve a Memory Store, a beta Claude Managed Agents endpoint on Amazon Bedrock: `GET /anthropic/v1/memory_stores/{memory_store_id}`. A memory store is a named container for agent memories. The documented example sends these two headers:

```bash
-H 'anthropic-version: 2026-10-21' \
-H 'anthropic-beta: managed-agents-2026-04-01'
```

The version header carries `2026-10-21`, and the beta header carries `managed-agents-2026-04-01`. Both are listed as optional for this endpoint, and copying them makes Diego's saved request match the example.